# Code review: preparing an MCP Python SDK server for hosting

**Submitted change**, meant to deploy a room booking MCP server at `rooms.example.com`:

```python
if __name__ == "__main__":
    mcp.run(transport="streamable-http")
```

**Comment 1: the server isn't reachable from the network.** This line is enough for a local test, but without `host="0.0.0.0"` only programs on the same computer can reach the server. On a hosting service, requests come in over the network.

**Comment 2: list the public hostname.** Set `allowed_hosts` through `TransportSecuritySettings`. The SDK refuses requests sent to any name outside that list. Include the hostname twice, once bare and once ending in `:*`, which matches any port number; the SDK's deployment guide asks for both forms.

**Suggested replacement:**

```python
from mcp.server.transport_security import TransportSecuritySettings

security = TransportSecuritySettings(
    allowed_hosts=["rooms.example.com", "rooms.example.com:*"],
)

if __name__ == "__main__":
    mcp.run(
        transport="streamable-http",
        host="0.0.0.0",
        transport_security=security,
    )
```

**Comment 3 (blocking): there is no sign-in.** The `allowed_hosts` list checks which name a request was sent to, not who sent it. Deciding who can call the tools is the job of sign-in, and without it anyone holding the URL can book rooms. Skipping sign-in is acceptable only when every tool is safe for anyone to use. Hosting for the Claude app goes in this order: add sign-in, accept requests over the network, deploy to a hosting service, then enter the URL in the Claude app. This change starts past step one.

**Comment 4: local runs.** Teammates who run the new code on their own computers should add `"localhost:*"` to `allowed_hosts` and drop `host="0.0.0.0"`, so that others on their network can't reach the server.